Five lines of copying, one per field, sit between Claude's request for an insurance price and the pricing function in a van-leasing company's chat. If the requested tool is one the code does not know, nothing happens at all.

Anthropic's customer support chatbot example, in Python with `claude-opus-5-6` and client-side tool use, routes requests through one method. It receives the `name` and `input` of the `tool_use` block:

```python
def handle_tool_use(self, func_name, func_params):
    if func_name == "get_quote":
        premium = get_quote(**func_params)
        return f"Quote generated: ${premium:.2f} per month"

    raise Exception("An unexpected tool was used")
```

`**func_params` passes Claude's `input` arguments straight to the application's own `get_quote(make, model, year, mileage, driver_age)`, which returns a monthly premium in USD. A premium of 100 becomes "Quote generated: $100.00 per month", the string sent back as the `tool_result` content. Any other tool name raises "An unexpected tool was used".